An expense-report agent built on Claude Fable 5.1 gains a "submit report" tool once the user has uploaded receipts, and loses the upload tool at the same moment. The code simply rebuilds the tool list for each stage. At every stage change, the reasoning the agent did about earlier receipts becomes invalid.

Preserved thinking on the Claude API explains the symptom. Its prefix check verifies that the context behind each replayed `thinking` block is unchanged, and the tool definitions belong to that comparison. Adding or removing a plain tool mid-conversation invalidates every thinking block produced before the change, just as editing a definition does, and is reported as `tool_set_changed`.

The agent should stop rebuilding the list. Tools can be added or withdrawn by reference, with each tool's text frozen for the conversation. Under the `inline-tools-2026-09-15` beta, a new definition can also be appended in a `tool_addition`.